# How to set up a Claude Code session from the command line

Four Claude Code CLI flags let you fix a session's model, permission mode, name and browser access at launch.

**1. Pick the model.** Pass `--model` with a model alias (`sonnet`, `opus`, `haiku` and `fable` are examples) or with a model's full name, such as `claude-sonnet-5`. The choice covers the current session and wins over both the `model` setting and the `ANTHROPIC_MODEL` environment variable.

**2. Pick the starting permission mode.** `--permission-mode` takes `default`, `acceptEdits`, `plan`, `auto`, `dontAsk` or `bypassPermissions`. It also takes `manual`, which is another name for `default`. Whatever `defaultMode` says in your settings files, the flag overrides it.

**3. Label the session.** `--name`, or `-n` for short, gives the session a display name that appears in `/resume` and in the terminal title.

**4. Turn off the browser if you don't want it.** `--no-chrome` disables Chrome browser integration for this session.

Put together, the launch command looks like this:

```bash
claude --model claude-sonnet-5 --permission-mode plan -n "my-feature-work" --no-chrome
```

To come back to the work later, resume by the name you chose:

```bash
claude --resume my-feature-work
```

If the name stops describing the work while the session is open, run `/rename` inside it. That command changes the name mid-session and also puts it on the prompt bar.